# Questions newcomers ask about MCP working groups

**What are working groups and interest groups?**
They are how work on the Model Context Protocol (MCP) is organized. Both kinds hold meetings and both are represented on Discord, where contributors discuss the protocol.

**Do I need to be invited to a meeting?**
No. Anyone may attend and speak, with no role required, and the same is true of opening an issue or commenting on a pull request. The calendar is at meet.modelcontextprotocol.io. Read the Antitrust Policy before you go.

**How do I make first contact?**
Join Discord and pick the working group or channel for your area, falling back to `#general` if none matches. The group's page tells you who its leads are. Post in the group's channel to say what you want to work on.

**What if I have no project in mind?**
Ask in the channel what needs doing, or browse the open issues in the specification repository, github.com/modelcontextprotocol/modelcontextprotocol.

**I do have an idea, and it changes the protocol. Where do I begin?**
Begin with the roadmap and see whether the idea matches the current focus. Protocol changes travel as Specification Enhancement Proposals (SEPs), and a SEP in one of the roadmap's priority areas receives expedited review. Next, present the idea to the working group responsible for the area, either at a meeting or in its channel. The eventual SEP pull request has to link to that discussion.

**My area has an interest group but no working group. Who sponsors the SEP?**
A working group does. The interest group can create one by using the forming-a-group process, and the working group it starts then sponsors the proposal.